Mei already signed in to her organization this morning, so she is confused when Claude Code answers her prompt with `You are not signed in to Google Cloud`.

Her organization uses in-app sign-in to its cloud provider, set up in the Enterprise Admin Console, and that takes a second sign-in. She runs `/login` in Claude Code. VS Code users run `claude auth login --organization-gateway` in a terminal instead. Until then, Claude Code refuses each prompt, also in `claude -p`. `You are not signed in to Microsoft Foundry` means the same thing. The same step resolves messages that begin with any of these:

* `Your sign-in to Google Cloud has ended`
* `Your sign-in to Microsoft Foundry has ended`
* `The request to renew your sign-in to Google Cloud was refused`
* `The request to renew your sign-in to Microsoft Foundry was refused`